Should an agent that sorts bug reports for a smart-thermostat app fill in a multi-heading write-up, or just state its verdict? The firmware lead assumes that the longer form yields better sorting.

Anthropic measured this on a small bug-report triage agent, using an earlier Claude model. Model and tools stayed fixed, only the final-answer instruction changed, and each format ran three times:

| Final-answer format | Cost per run |
| --- | --- |
| One line | $0.49 USD |
| Two lines (the original) | $0.57 USD |
| Memo with six headed sections | $1.40 USD |

Every format scored between 78% and 85% correct against the labels, within run-to-run noise of the others. The memo raised the price far more than it changed accuracy. For the thermostat agent, the final-answer instruction should ask Claude for one or two lines unless engineers will actually read the sections.